Applying the Enterprise Frontier Safeguards (EFS) S3 bucket Terraform file a second time calls for the original region and variable values. The exceptions are `review_expiry_days` and, if Anthropic provides a new figure, `transcripts_expiry_days`. A changed `organization_id` or `user_profile_id` halts the apply, and pushing it through swaps out the roles, cutting Anthropic off from a bucket that has passed the Claude Console's "Test setup". Role names embed 20 characters built from both ids (combined in `external_id`) and the bucket name, in a local called `role_digest`:

```hcl
role_digest = substr(sha256("${local.external_id}/${var.bucket_name}"), 0, 20)
```